An IT administrator at a design agency is setting up a connection in the admin settings for Claude Tag. He picks one of the ready-made connection forms and realizes partway through that the preset does not match the service his agency actually runs. He expects to have to cancel and begin the whole process again.

The Claude Code 2.1.267 release notes, dated September 9, 2026, listed a Claude Tag addition for this moment. The preset connection forms in Claude Tag admin settings gained a link labeled "Use a custom connector". Selecting that link switches the setup to a custom connection without starting over. The administrator looks for the link on the preset form he already has open and continues from there with a custom connection.